A bug triage agent for a mobile app team has just finished analyzing crash logs, and the developer now wants it to reach Linear without starting a new conversation.

Claude Managed Agents supports this through `sessions.update()`, which changes the tools and MCP servers of an existing session. In Python, the beta call takes the session ID and an `agent` object with `tools` and `mcp_servers` arrays. Two entries work as a pair: the server entry supplies a name and URL, and the `mcp_toolset` entry refers to that name.

```python
client.beta.sessions.update(
    session.id,
    agent={
        "tools": [
            {"type": "mcp_toolset", "mcp_server_name": "linear"},
        ],
        "mcp_servers": [{"type": "url", "name": "linear", "url": "https://mcp.linear.app/sse"}],
    },
)
```

Both arrays are full replacements, so any existing tools and servers that the session should keep must be listed too, with their settings. The session must be `idle`, and the stored agent is unaffected.